Ratehub Mortgage, a Claude marketplace plugin for comparing mortgage rates in Canada, names three kinds of users in its listing. They are first-time home buyers, people renewing their mortgage and people refinancing. For each of these groups, the listing says the tool compares real-time mortgage rates in order to help save time and money.